The `--no-browser` flag of `claude mcp login`, Claude Code's shell command for OAuth sign-in to a Model Context Protocol (MCP) server, forces the URL prompt even when a local browser is detected.

```bash
claude mcp login sentry --no-browser
```

In this flow you open the printed authorization URL yourself and paste the full redirect URL from the browser's address bar back at the prompt, a step that needs an interactive terminal.